After connecting an agent to Slack and Linear for a game studio's bug-triage tool, a developer tries to start a run. The request fails immediately with a 400 error that names blocked hosts. The previous day, before those connections were added, runs started fine.

The cause is in the Claude Managed Agents environment, the config for the agent's sandbox. It uses `limited` networking, and the agent now declares MCP servers, the connections through which it reaches third-party services. Under `limited` networking, those servers must be allowed or session creation fails with that 400.

Either of two changes to the environment's networking fixes it. One is a single setting:

```yaml
allow_mcp_servers: true
```

The other is to list every MCP server domain in `allowed_hosts`. The list must cover all declared servers, and the hosts named in the error show which ones are blocked.